`CLAUDE_CODE_DISABLE_POWERSHELL_PARSER_OVERLAP` is an environment variable introduced in Claude Code 2.1.333. Set to `1`, it makes Claude Code stop a slow PowerShell parser before the retry of that parser starts. The result is that the original parser and its retry don't run together.

```
CLAUDE_CODE_DISABLE_POWERSHELL_PARSER_OVERLAP=1
```